The finance lead of a translation agency asks why one job's cost kept rising for a while after it hit its spending limit. The developer had assumed that the limit froze everything at once.

The agency's agent uses Claude Managed Agents (beta, header `managed-agents-2026-04-01`) with async tools, and the limit is a session budget. At the budget's cap, new calls don't run, but work already underway is handled differently. Scripts that are still open, along with their open calls, can continue, and they keep adding to the session's list cost until they end.

Approvals count too. If a call is waiting for permission and the developer's application allows it while the session is at the cap, that call still runs. The developer should therefore plan for cost to accrue past the cap, and should treat an approval sent at the cap as one that will be carried out.